A treasury analyst sees a sale of tokens with a cost figure beside it, but he cannot tell which earlier purchases produced that figure, when they happened or which wallet made them. TRES Finance, a blockchain accounting product, exposes that detail in the Cost Breakdown Raw Transactions report, which the TRES Finance Report Catalog calls the "Deepest transaction export."

The report has the API type `COST_BREAKDOWN_RAW_TRANSACTIONS` and one tab, raw_data. It holds everything in the Realized Gains & Losses report and adds five columns about lots, the acquisitions consumed by a sale: COGS Lot Date, COGS Lot Price, COGS Lot Quantity, COGS Lot Wallet and COGS Lot TX Hash. COGS stands for cost of goods sold. Realized Gains & Losses carries the same data without this lot detail.